The checkout page is down, and on-call engineer Gareth has a fix that must merge immediately. Two other pull requests also wait in his queue: a payment refactor written by three people, and a draft. Which deserve an automated review?

The README of Anthropic's Code Review Plugin advises against `/code-review` for urgent hotfixes requiring immediate merge, so Gareth's fix goes without it. It also lists closed, draft, trivial automated and already-reviewed PRs as cases not to use it for, and the command skips those automatically. That covers the draft.

The refactor is a good fit. The README recommends the command for all pull requests with meaningful changes, PRs touching critical code paths, PRs from multiple contributors, and PRs where guideline compliance matters. Urgent hotfixes are the one listed exception not marked as automatically skipped, so that decision falls to Gareth.